An esports studio is reviewing the configuration of its match-commentary agent on Claude Managed Agents. A draft raises the agent's speed setting, and the producer asks whether the token budget, calculated from the ordinary price table, still holds.

It doesn't. The setting in question is the agent's `model.speed`. When `model.speed` is set to `"fast"`, fast mode premium pricing applies to the Claude Managed Agents sessions running that agent. Running inside a managed session gives no exemption from the premium, so the standard per-model token rates no longer describe the bill.

The developer should redo the token estimate with fast mode rates before approving the change, or else not set `model.speed` to `"fast"`. Session runtime remains its own line item at $0.08 USD per session-hour. For sessions on Amazon Bedrock, AWS does the billing, and Anthropic's Managed Agents pricing doesn't apply.